# Code review: disabling one-step artifact updates in Claude Code

**Change under review:** a developer added an `env` block to `~/.claude/settings.json`.

```json
{
  "env": {
    "CLAUDE_CODE_ARTIFACT_PUBLISH_EDITS": "0"
  }
}
```

**Author's note:** "I want Claude to stop changing the artifact's file during a publish. I saved this and carried on in the session I had open."

**Background for other reviewers.** Artifacts are live pages that Claude Code publishes to claude.ai on Pro, Max, Ultra, Team, and Enterprise plans. When you ask Claude to revise one, or a long-running task republishes as it progresses, the new version goes to the same URL. A one-step update is a small change that Claude makes to the artifact's file as part of the publish itself, instead of through an `Edit` or `Write` call.

**Comment 1, approved.** The variable name and value are correct. Setting `CLAUDE_CODE_ARTIFACT_PUBLISH_EDITS` to `0` turns one-step updates off, and the `env` block of `~/.claude/settings.json` is a valid place for it.

**Comment 2, action needed.** Saving the file isn't enough. A running session doesn't reread this variable, so the session you kept open hasn't picked up the change. Quit Claude Code and relaunch it.

**Comment 3, for recognition.** A publish prompt that includes a sentence such as `Also makes 1 edit to that file on disk.` is describing a one-step update. Approving that prompt makes Claude Code publish the page and then write the change to your file.